A 400 error from a computer use request right after an upgrade to Claude Sonnet 5.6 can point to the tool named in the request. If it's `computer_20251124`, the tool worked before because Claude Sonnet 5.5 accepts it on Amazon Bedrock, whereas the newer model refuses it. Two changes resolve the error: the agent loop gets updated, and the request switches to the toolset that Claude Sonnet 5.6 requires, `computer_toolset_20260801`.